**Q: I asked Claude to search for something "near me" and the results were for my area, even though I never said where I am. How would it know that?**

Claude may have used your location as inferred from your IP address. When web search is enabled in the Claude apps and you make a request for localized results, Claude may draw on that IP-based location to respond. A question about what's near you is that kind of request. The location in this case is an inference from the IP address, which explains how results can reflect your area without your having typed a place name. This behavior is listed among the limitations of Claude's web search.